Citations on `search_result` blocks in the Claude Messages API are automatic once enabled. On models that support search results, such as `claude-opus-5`, Claude needs no special prompting: the developer asks the question, and citations appear on the response text blocks that draw on the supplied content. This holds whether the blocks arrive in a tool result or directly in a user message.